**Many questions, one annual report**

An equity analyst, Gabriel, has a very long annual report and a list of fifteen questions about revenue, staffing and risks. His Claude API script sends the entire report with every question, so Claude processes the same pages fifteen times.

Document analysis workflows like this, with multiple questions about the same large document, are among the scenarios where prompt caching works best. With prompt caching, the first request makes Claude tokenize the report, create embeddings and add context as usual, and writes the results to a cache. The later questions read from that cache, so they execute more quickly and cost less for the cached portion.

Gabriel should ask his questions close together. Cached content lives for 5 minutes by default, and each reuse refreshes that timer at no extra cost.